`chat:read:admin` is a Zoom classic OAuth scope that carries the description "View Chat Message Info", the same label as `chat:read`. In the scope reference of the Zoom plugin in Anthropic's knowledge-work-plugins repository, it has six associated APIs: List custom emojis, List shared space channels, Get a shared space, List shared space members, List pinned history messages of channel, and List shared spaces. That matches the `chat:read` list with one omission, Get file info.